Waiting for an old Compliance Access Key to lapse does not work, because this Claude Compliance API key type has no automatic expiry. Someone has to delete it, and the place depends on the key type. For a Console Admin API key, go to `platform.claude.com/keys/admin-keys`, the Claude Console's Admin keys page. For a Compliance Access Key, sign in to claude.ai, choose **API** under **Organization settings**, and use the **Keys** section.